Send Claude API requests to several models without setting `effort`, and they will not all start from the same level. Claude Opus 5.6, Claude Sonnet 5.6, and Claude Haiku 5.5 fall back to `medium`. Claude Fable 5.2 and the legacy Claude Sonnet 5 fall back to `high`. Anthropic's comparison table reports this fallback under "default effort", and an empty entry signals a model that lacks support for the parameter.